To find out why a podcast-transcript Q&A tool keeps missing the cache, a developer wrote a script that saves full prompts to disk and diffs them. Cache diagnostics on Claude's Messages API does the comparison using a much smaller record called a fingerprint. The API stores one only when a request includes the `diagnostics` object, so that object is the opt-in and belongs on every turn, starting with this one:

```json
{"diagnostics": {"previous_message_id": null}}
```

Each fingerprint holds nothing but cryptographic hashes and token-count estimates. It is keyed by the response `id`, which is why the next request passes that `id` as `previous_message_id`. The record is scoped to the developer's organization and workspace, expires after a short period, and serves no other purpose. Requests sent without the object leave no fingerprint to compare against later.